# Troubleshooting: 401 `authentication_error` from the Claude API

**Symptom.** Calls to the Claude API return HTTP 401 Unauthorized with the error type `authentication_error`. Retrying is not the remedy, since 401 is a non-retryable error.

**Is a credential reaching the API?** A request with no `x-api-key` or `Authorization` header gets a 401. The Anthropic Python and TypeScript SDKs behave differently when they have no credential at all: they fail before sending the request, so there is no 401 response for your code to catch.

**Is the key itself good?** A key in an invalid format is rejected with a 401. So is a key that has been revoked or deleted.

**Are two environment variables competing?** If `ANTHROPIC_API_KEY` and `ANTHROPIC_AUTH_TOKEN` are both set, the API key wins over the token. Some older SDK major versions send both headers. A stale key left in `ANTHROPIC_API_KEY` makes requests fail even though the token in `ANTHROPIC_AUTH_TOKEN` is valid. Unset the variable you do not mean to use. To keep the token, for example:

```bash
unset ANTHROPIC_API_KEY
```

**Is an OAuth token in the wrong header?** In raw HTTP calls, an OAuth bearer token sent through `x-api-key` causes a 401. Send it this way:

```
Authorization: Bearer <token>
```

**General fix.** There are two ways to supply a credential. One is to set the `ANTHROPIC_API_KEY` environment variable. The other is to log in with the `ant` command-line tool and leave the SDK client constructor empty:

```bash
ant auth login
```